A freelance web developer keeps a close watch on how much of his Claude usage he spends. Before testing automated review against a client project's old bugs, he has two questions: can he get the feature, and will it draw on his allowance?

The feature is `/eval-builder` in Claude Code, a command that shows which past bugs `/code-review` would have caught. As announced on December 14, 2026, `/eval-builder` is in beta for eligible Claude subscriptions, so access depends on whether his subscription is eligible.

Usage is affected at two stages. Building a test set from old pull requests counts toward his usage, and running evals counts as well. If he adds a rule to `REVIEW.md` for missed bugs and reruns the eval to see whether the rule helped, that run also counts toward his usage.